The customer-inquiry-intake skill in the Claude for Manufacturing plugin lists three signals worth checking to tell whether a request for quotation (RFQ) revises an earlier one. The first is the customer's own reference reappearing. The second is the same part and customer showing up within a short window. The third is the wording "revised," "updated," or "rev 2" in a filename or subject line.